Two different setup mistakes share one status code when you manage webhook endpoints for events about your organization: leaving out the beta header and using an unsupported kind of credential. On Claude API organization webhooks (beta, `/v1/organizations/webhooks`), either one gives a `404`. The Python SDK sends `anthropic-beta: webhooks-2026-10-07` itself, so a `404` from the call below has some other cause, and the kind of credential in `ANTHROPIC_API_KEY` is one to check.

```python
client = anthropic.Anthropic()

endpoints = client.beta.organization.webhooks.list()
```